As long as any one thread is `running`, a Claude Managed Agents (beta) multiagent session is not `idle`, even if another subagent called a custom tool a while ago. A client can respond per call instead of per session: the `agent.custom_tool_use` event is cross-posted to the session-level stream, and its arrival is enough to act on that call's outcome. The event that the client has no need to wait for, and that can come much later, is `session.status_idle`.